A developer at a recipe-planning startup has spent a week trying to speed up a Claude API feature that drafts weekly menus. Her notes are scattered across chat messages and a half-filled spreadsheet, and nobody can say which ideas were looked at or how they turned out.

The measured search, a latency-optimization procedure that weighs many changes against each other on an eval, records this in an options table. Each lever, meaning each change that might cut latency, gets exactly one row once it has been looked at. The columns are fixed:

`Option | What it moves | Status | Result: seconds, quality, cost | Note`

She can write one row for caching, one for effort, one for fast mode, and so on. Levers that were considered and skipped get rows too. The procedure assumes an eval covering the workload, a wish to compare many changes, and a budget approved or about to be.